Reasoning that Claude produces partway through a tool-call loop is charged in more than one way. Take an agent that thinks after its first tool result and then makes further calls: that thinking counts as output when it is produced, and afterward it counts as input for the remainder of the turn. The same holds for every later round of thinking. This cost pattern belongs to interleaved thinking, the Claude feature for thinking between tool calls.